# What `null` means in Safety Case data

Several fields in Anthropic's Safety Cases API (beta, part of the Compliance API) can be `null`, and the meaning depends on the field. A Safety Case is something Anthropic sends for a team to investigate and answer; `GET /v1/compliance/review/cases/{case_id}` reads one. The object has `type` `compliance_review_case`, an `id` like `rvc_01Hq3Zt8KpWv5NcR2yLbXs7D`, `organization_id`, `workspace_id`, `status`, `created_at`, `updated_at`, `policy_categories` such as `["cyber"]`, `enforcement_action`, and `transcripts`. Each transcript entry pairs an `item_id`, for example `msg_01XFDUDYJgAACzvnptvVoYEL`, with a `user_profile_id`.

Anthropic can also write Safety Case files to a bucket in the customer's cloud account, and those treat some empty values differently.

| Field | In the API | In the file |
| --- | --- | --- |
| `transcripts[].user_profile_id` | `null` if none exists, or if the message is more than 28 days old | Key omitted if none exists |
| `status.reason` on a closed case | Always present | Can be `null` |

So a `null` profile ID from the API has two possible causes, and only file readers must handle a closed case with no reason. When a reason exists, `status.reason.type` is `responded`, `window_ended` or `ended_by_anthropic`, and Anthropic can add others.

Three more fields deserve a null check:

* `enforcement_action` on a Safety Case can be `null`.
* `respond_by` on a Safety Notice, Anthropic's message about cases or the whole organization, is `null` when no deadline was set.
* `next_page` on a list response is `null` when paging is finished. A short or empty page doesn't signal that.

Absent keys are a separate matter. Files have no `type` or `organization_id`. API responses have no `schema_version`, `transcripts[].object_key` or `derived_data_object_keys`.